While preparing storage for a warehouse inventory assistant, an engineer connects the wrong S3 bucket in the Claude Console. He wants to remove the connection but worries that the bucket will vanish along with it.

The bucket stays. For Enterprise Frontier Safeguards (EFS), a beta feature on Claude Platform on AWS, the `aws-external-anthropic` IAM action `DeregisterAccountExternalStorage` deletes a storage destination, meaning the connection to your bucket. It doesn't delete the S3 bucket itself.

If he signs in under a custom IAM policy, that policy should allow the action on `Resource: "*"`. The `AnthropicFullAccess` policy includes permission to set up storage.

Timing matters here. Once a workspace uses a bucket, the bucket is tied to the organization and its storage destination can't be deleted. The engineer can remove this one only while no workspace has used it.